**Declaring LSP servers in two places**

A Claude Code plugin can define language (LSP) servers in `.lsp.json` and in its manifest at once, and the two sets are combined. On a name collision the manifest wins: if both define `gopls`, the manifest's `gopls` replaces the entry from `.lsp.json`. On the manifest side, the value may be an inline map from server names to configurations, a path to a JSON file, or an array of such values. The key that holds it in `.claude-plugin/plugin.json` is `lspServers`.